**My signed image URLs expire after a while. Will swapping in a new one break Claude's earlier thinking?**

A fresh signed URL is fine as long as it serves the same file. On Claude models with preserved thinking, the Claude API runs a prefix check: if the system prompt, tools, or an earlier message changed, the thinking after that point can become invalid, and the request can get a 400 error. For a file sent by URL, what the API compares is the bytes it fetched. The URL string isn't the thing being matched. When your signed link expires, generate another one for that same file, put it in the old message, and carry on with the conversation.